**Getting the check to the teacher**

A file saved only in `/tmp` is never delivered to the teacher, because the runtime delivers from `$OUTPUT_DIR`. To avoid that, Claude is instructed to make the directory, put both the student and teacher HTML documents in it, and list its contents to verify that each exists and is non-trivial. The first step is:

```bash
mkdir -p "$OUTPUT_DIR"
```

If `$OUTPUT_DIR` is absent, the fallback is to place the two documents inline in the reply with a clear separation between them. These delivery steps come from the `k12-check-for-understanding` skill in Anthropic's anthropics/k12-teacher-skills repository.